`permission_mode="dontAsk"` in the Claude Agent SDK never shows a permission prompt and denies any tool call that was not pre-approved. It differs from the `auto` permission mode, which also runs without routine prompts but has a model classifier approve or deny each call at runtime. The Claude Cookbook's scheduled repository reviewer, written in Python, picks `dontAsk` so its tool surface stays fixed to the allow rules in `allowed_tools`.

```python
from claude_agent_sdk import ClaudeAgentOptions

options = ClaudeAgentOptions(permission_mode="dontAsk")
```